Picking the most relevant quote from a document is one measure of a good source reference, and the method used to request references affects it. Anthropic evaluated approaches that rely only on prompting Claude against a dedicated Claude API capability and found the dedicated one significantly more likely to select the most relevant quotes. That capability is the citations feature.